Recordings already stored in S3, such as a call archive or a media library, can be transcribed as one job. A request naming an input prefix and an output prefix goes to `POST /aiservices/scribe/jobs`, and either a webhook or polling follows its progress. Per-file outcomes come from `/jobs/{jobId}/files`, after which the transcripts are loaded into a search, analytics or storage system. That sequence is Zoom Scribe batch mode as set out in the `scribe` skill of the partner-built Zoom plugin for Claude.